Staff at a nonprofit organization that works with Candid, Benevity or Blackbaud can link those services to Claude by way of connectors, which are integrations with outside tools and data sources. All three come under the industry solution named Claude for Nonprofits. An administrator introducing Claude to such an organization can begin with the getting-started material that accompanies them.